Until an organization has verified its domain, it has no way to configure single sign-on (SSO) for Claude Enterprise, so verification has to come first. With the domain verified, administrators should try the configuration on a small pilot group before rolling it out widely, and require it for all access only after it has been validated. The protocols that Claude Enterprise supports for SSO are OIDC, which stands for OpenID Connect, and SAML 2.0.